What has to be ready before the first line of agent code is written? On the Claude API, two things: an account and a way to authenticate. For authentication, a developer picks one method, for example an API key or a sign-in with Anthropic's `ant` CLI. The account is a Claude Console account, which you create or log in to at https://platform.claude.com/. With both in hand, work on Claude Managed Agents (beta) can move on to creating an agent.